Two buttons confirm commands sent from a phone or browser to a local Claude Code session through Remote Control. **Run ultrareview** is what you choose when Claude Code prompts you after `/ultrareview`. **Start auto-fix** is offered by the app after `/autofix-pr`, and choosing it starts a cloud session where your instructions go. Both commands need Claude Code v2.1.345 or later and feature-flag fetching switched on.